**Restoring a built-in plugin that was switched off in bulk**

A built-in Claude Code plugin that is normally on by default may be off because of an earlier bulk disable. Running `claude plugin enable cc-plugin-<name>@builtin` brings it back. Version 2.1.353 (December 18, 2026) removed the cause by leaving default-on built-in plugins alone during this command:

```
claude plugin disable --all
```